**Designing a table for Safety Notices. One required foreign key to the case plus a text column. Good enough?**

A single required key won't fit. In Enterprise Frontier Safeguards (beta), a Safety Notice can be about one Safety Case, several, or your organization as a whole. Its `case_ids` field is a list of case IDs:

```json
"case_ids": ["rvc_01Hq3Zt8KpWv5NcR2yLbXs7D"]
```

An empty list signals an organization-wide notice, so let a notice link to zero or more cases.

For the text column, `message` holds the request, warning, or question and runs up to 2,000 characters. It never quotes a Transcript, which is the readable copy of a message's prompt and response, so reviewers who need the conversation must open the Transcript itself.